Every Friday, the week's counsel feedback at Anthropic is meant to become a proposed update to the shared instructions used in the marketing legal review Slack channel. Claude Tag is instructed to review the feedback and put the proposal forward for a lawyer's approval. According to Anthropic's August 28, 2026 post, an earlier feedback loop in the channel inspired the routine, and the person who created it and approves the updates is product counsel Molly Villagra.